**A plugin suggestion after Claude creates a file**

In Claude Code, a marketplace plugin suggestion can follow from a file that Claude wrote or edited, not only from one it read. If Claude creates a new `.tf` file during the session, a plugin watching `**/*.tf` can match on it. The project's `CLAUDE.md` memory files, which load automatically, are tested too. Two of the relevance signals defined in `marketplace.json` have this wider reach: the path-glob signal `filesRead` and the package-dependency signal `manifestDeps`.